**Decision guide: getting a change to reach Claude Desktop in Claude for Government**

A change can depend on where it was saved, which Claude Desktop version a member runs, and whether the app has restarted. Use the case that matches your situation.

**You manage several organizations and are about to save a setting.** Read the scope first. Release 2026.09.03.1 improved the Admin Console for tenant admins in this position, so that every page shows which organization or tenant the changes apply to.

**You want to control how soon a settings change is applied.** Use "Restart deadline for configuration changes", which release 2026.08.28.1 added under Config > Compliance and telemetry. It sets how long members can keep working after the change before Claude Desktop requires the restart that applies it. A shorter deadline forces the restart sooner, and a longer one gives members more working time. The setting takes effect only on Claude Desktop 1.40609.0 or later.

**Your network blocks `api.anthropic.com` and Code sessions need to fetch web pages.** Release 2026.09.08.1 fixed the failure this caused: Code sessions in Claude Desktop stopped contacting that host before fetching a page. Members need Claude Desktop 1.37937.0 or later, followed by a restart.

| Need | Minimum Claude Desktop version |
|---|---|
| Web fetch fix for Code sessions | 1.37937.0, after a restart |
| Restart deadline setting | 1.40609.0 |

A member on a version from 1.37937.0 up to, but not including, 1.40609.0 gets the web fetch fix after restarting, but the restart deadline does not take effect for that member.